**Q: Is my network broken? Opening the event stream for a Claude Managed Agents session from the PHP SDK never hands control back, even though I can create sessions fine.**

The likely cause is the HTTP client, not the network. A session's event stream is open-ended: the response keeps going for as long as there are events to deliver. PHP's default PSR-18 client buffers responses, so it waits for an ending that doesn't arrive, and `$client->beta->sessions->events->streamStream()` never returns.

The fix is a streaming transporter, meaning an HTTP client that passes data along as it comes in. Guzzle does this in stream mode:

```php
$streamingClient = new GuzzleHttp\Client(['stream' => true]);
```

Pass it to `streamStream()` as `requestOptions: ['transporter' => $streamingClient]`. Calls such as session creation don't need it and keep the default client.